**A first image, a truncated tool call, a fallback reply**

A user attaches a screenshot to a chat that has been text-only so far. An agent's tool call is cut short by `max_tokens`. A fallback model writes a turn. In the first case the new content may be something the server-held conversation cannot accept, and in the other two the Claude Messages API did not store the preceding turn. Each of these, along with plain expiry, can make a continue request on a message thread (beta) fail with a 404 whose `error.details.error_code` is `thread_not_found`.